**Nobody reads the thinking in our app**

*We never render Claude's thinking to users. Is there any speed benefit in telling the Claude API not to stream it in readable form?*

There can be. Set the `display` field on the thinking configuration so that nothing readable streams during the thinking phase, and the final text can start sooner. Be clear about what moves: the thinking still runs in full, and the only thing that can start earlier is the text after it. The stream can also open with seconds of nothing, so consider filling that gap from your application. The values and the default depend on the model. Compare time to first text and time to finish before and after, and confirm the change with your eval.